Anyone with evals, variables, or saved prompts in the Claude Console's older prompt tool learned on July 17, 2026 that the updated Workbench (platform.claude.com/playground) did not support them. Export was offered from the banner and under **Organizational Settings** for whatever data a user wished to keep. The tool being sunset, with access ending on August 17, 2026, was the legacy Workbench at platform.claude.com/workbench.